The lead-triage skill in Anthropic's Small Business plugin tells Claude to cap engagement signals, such as email opens, at 30 days so that stale data cannot inflate a lead's score. When every signal for a lead is older than 30 days, the engagement score is set to 0 and the talking point carries this note, with the last date filled in:

```
"Engagement signals are stale (last: [date]) — approach as cold outreach."
```